**Counting added and removed lines for a release log**

A greenhouse controller vendor lets Claude tweak device settings files and wants each log entry to read like "line 3: 1 removed, 1 added." The team currently snapshots files before and after to work that out.

Claude's code execution tool returns these numbers directly. The `str_replace` command of its `text_editor_code_execution` sub-tool edits the file at `path` by swapping `old_str` for `new_str`. Changing `"debug": true` to `"debug": false` in `config.json` yields:

```json
{
  "type": "text_editor_code_execution_str_replace_result",
  "old_start": 3,
  "old_lines": 1,
  "new_start": 3,
  "new_lines": 1,
  "lines": ["-  \"debug\": true", "+  \"debug\": false"]
}
```

`old_start` and `old_lines` locate the change in the earlier text, while `new_start` and `new_lines` locate it afterward. In `lines`, the diff marks removals with a leading `-` and additions with `+`, ready to count or print.